**I deleted a session. Is its risk review gone too?**

*Cleaning up old sessions on our self-hosted Claude Managed Agents server, and I expected the risk detection results to disappear along with them.*

The review remains. Risk detection is the feature in which Claude examines your agents' sessions for risky behavior such as credential misuse or prompt injection. The reviews it produces are kept in your database, and they stay there after you delete the session that was reviewed. When you plan a cleanup on your self-hosted server, don't count on session deletion to remove the corresponding reviews.